**Five mistaken beliefs about building developer tools on Claude Opus 4.8**

**"Token usage is the same however the user interacts."** Claude Opus 4.8 tends to spend more tokens in an interactive coding agent with many user turns than in an autonomous agent with one, chiefly because it reasons more after each user turn. That reasoning can improve coherence over long horizons, instruction following, and coding quality.

**"Revealing requirements piece by piece is harmless."** Compared with a well-specified task given at the outset, vague prompts spread over several turns tend to lower token efficiency on Claude Opus 4.8, and sometimes performance as well.

**"Our reviewer reports fewer bugs, so the model got worse."** Claude Opus 4.8 finds bugs meaningfully better than prior models. Internal evals show gains in recall (real bugs caught) and in precision (reports that are correct). An initial recall dip in a review harness that was tuned for an earlier model is likely an effect of that harness.

**"Asking for important bugs is a clear enough filter."** When Claude Opus 4.8 should filter its own findings in a single pass, it needs a concrete threshold in place of a qualitative word. One example is: "report any bugs that could cause incorrect behavior, a test failure, or a misleading result; only omit nits like pure style or naming preferences."

**"Computer use needs the largest possible screenshots."** Computer use, in which the model operates a computer from screen images, works on Claude Opus 4.8 across resolutions, with a ceiling of 2576px / 3.75MP. Internal testing found 1080p images to be a good compromise between performance and cost.